What goes where? A junior engineer on a dog-grooming appointment app must post to a Claude API path that the Anthropic Go SDK doesn't type, and he has the payload open as a stream instead of a struct. He assumes that he must convert it first.

The SDK's `client.Post` takes four arguments in order: a context, the endpoint path, the request parameters, and a pointer to the variable that receives the result. It returns an error, which the caller checks. The parameters are flexible. They can be an `io.Reader`, a `[]byte`, anything that `encoding/json` can serialize (a `map[string]any`, for example), or one of the library's own "...Params" structs. His stream is an `io.Reader`, so it goes in unchanged.

```go
params := strings.NewReader(`{"example": "value"}`)
var result *http.Response
err := client.Post(context.Background(), "/unspecified", params, &result)
if err != nil {
	// handle error
}
```

Here `/unspecified` and the body are placeholders.